**I assumed the SumUp plugin for Claude only handles Android card readers on the in-person side. Is that right?**

That's mistaken, because Android is only one of five terminal solutions named in the plugin's marketplace listing. The reference documentation bundled with the SumUp plugin for Claude covers the Android Reader SDK, the iOS Terminal SDK, Tap to Pay, Cloud API and Payment Switch. An iOS app therefore has its own documented SDK. Cloud API appears in one of the listing's sample prompts: "Set up SumUp Cloud API to control a Solo card reader remotely". These terminal solutions are part of the 18 integration types documented by the SumUp plugin, which also include server SDKs and online options.